**Copying photos in, restoring charts afterwards**

A knitting-pattern marketplace runs a formatting agent on its own machines. Before each session, a script copies gigabytes of sample photos into the working directory. Afterwards, another script restores the approved stitch charts in case they were changed.

Two options on `AgentToolContext`, the execution context for tool calls in self-hosted Claude Managed Agents workers (beta), address these needs:

- `allowed_roots` (TypeScript: `allowedRoots`; Go: `AllowedRoots`) lists directories beyond the working directory that the file tools `read`, `write`, `edit`, `glob` and `grep` can reach. The photo folder goes here, and the copy step is no longer needed for those tools.
- `read_only_roots` (TypeScript: `readOnlyRoots`; Go: `ReadOnlyRoots`) lists directories under which `write` and `edit` refuse paths. The charts folder inside the working directory goes here.

Both options govern file tools only. A `bash` command is unconstrained by either, so it could still alter the charts.